Before sharing his Claude Code plugin with a study group, a computer science student pastes its `plugin.json` into a generic JSON checker. The syntax is fine, but that tells him nothing about whether Claude Code will accept the fields and paths.

The authoritative check for a plugin manifest, the `plugin.json` file in `.claude-plugin/`, is `claude plugin validate`. He runs it from his shell and points it at the plugin directory:

```bash
claude plugin validate ./my-plugin
```

It answers with one of three results. `Validation passed` means the manifest loads. `Validation passed with warnings` means it loads but has something to fix, such as a missing `version`. `Validation failed` signals a problem such as a type mismatch or a missing path, which Claude Code also reports when it loads the plugin.